**Q: Our form has several steps. Can a Zoom Cobrowse session mask different fields on each step, and can I swap the rules mid-session?**

The Form Completion Assistant use case in the partner-built Zoom plugin (Anthropic's knowledge-work-plugins repository) calls this contextual masking. It picks the masked selectors by step number, as in its four-step sample loan form:

```javascript
const maskingRules = {
  1: ".none",              // No masking on basic info
  2: ".ssn, .dob",         // Mask ID fields
  3: ".account, .routing", // Mask financial fields
  4: ".none"               // No masking on loan details
};
```

Steps 1 and 4 mask nothing, step 2 masks `.ssn, .dob`, and step 3 masks `.account, .routing`. Swapping rules comes with a warning: the use case notes that updating the Zoom Cobrowse SDK's masking settings dynamically requires re-initialization in the current SDK version.